Fetching an auto receptionist's IVR in Zoom Phone and changing it call for separate granular OAuth scopes. For the fetch, an app needs `phone:read:auto_receptionist_ivr:admin` or its `:master` counterpart. For the change, it needs `phone:update:auto_receptionist_ivr:admin` or the matching `:master` scope. Those two endpoints are the ones listed in the Zoom Phone IVR table that the partner-built Zoom plugin in anthropics/knowledge-work-plugins keeps in `skills/oauth/references/granular-scopes.md`.